Stored fields on a Security posture attestation in claude.ai go beyond its value of Completed, Accepted risk, or Failed. The attestation records an organization's standing on a security control, and its fields also name that control, say when the attestation was made, give any end date, and identify the account of the person who attested. In some cases, where the control is automatic or information-only, they include a copy of the control's current value taken when the person attested.